**Two of our PHP services share the same Managed Agents helper code. One runs Anthropic SDK 1.0.0, the other an older release. Any incompatibility I should expect?**

Look at the `::with()` calls first. Before version 1.0.0, the Anthropic PHP SDK requires a `type:` argument on most of them. Code written for 1.0.0 and later leaves it out, as in this line from a Claude Managed Agents tool configuration:

```php
BetaManagedAgentsWebFetchToolConfigParams::with(enabled: false)
```

A helper built from calls in that style suits the 1.0.0 service and won't work unchanged on the older one. Since Anthropic's Managed Agents examples for PHP need 1.0.0 or newer, upgrading `anthropic-ai/sdk` in the older service lets both run the same code.